When a PDF task needs more than the main instructions of Anthropic's PDF skill provide, a separate document supplies the advanced features, longer worked examples and extra libraries. On the Python side it covers pypdfium2, and on the JavaScript side it covers pdf-lib and pdfjs-dist. That document carries the title "PDF Processing Advanced Reference" and lives at `skills/pdf/REFERENCE.md` in the anthropics/skills repository on GitHub.